An application that wants to send its own audio and video frames into a Zoom Video SDK for Linux session has to prepare this ahead of the join call, since the virtual devices must already be on the session context when `joinSession(session_context)` runs. Audio should be connected and unmuted. The custom microphone, an `IZoomVideoSDKVirtualAudioMic` implementation, goes in `session_context.virtualAudioMic`, while the custom `IZoomVideoSDKVideoSource` implementation goes in `session_context.externalVideoSource`.

```cpp
// BEFORE joining
session_context.audioOption.connect = true;
session_context.audioOption.mute = false;
session_context.virtualAudioMic = new VirtualMic();
session_context.externalVideoSource = new VirtualVideo();

// then join
video_sdk_obj->joinSession(session_context);
```